A biostatistician reading a trial forecast notices that the estimate leans on a placebo response figure and a dropout figure from earlier studies. She wonders whether numbers like these get singled out for review or only the final probability does.

The Clinical Trial Forecast skill, published in Anthropic's anthropics/life-sciences repository, answers this in the prompt for its claim-extraction step, which lists the report's checkable statements. That prompt asks for every quantitative fact that carries a recommendation or an estimate, and it names the kinds: trial design facts, prior-phase results, placebo rates and attrition, precedent effect sizes, attenuation factors, failure-mode rates, regulatory rules and timelines, and costs. Her two figures fall under placebo rates and attrition, so they belong in the extraction because the estimate depends on them.